A hobbyist running a capture-the-flag practice site notices two Claude Mythos entries among the models on Amazon Bedrock's `bedrock-runtime` endpoint. He would like to add them to his hint generator and asks whether an AWS account is enough.

It is not. Both have limited availability, and only organizations verified through Anthropic's verification programs can use them. The Cyber Verification Program is one such program.

A verified organization calls them by inference profile ID, meaning a routing prefix plus the base model ID. Claude Mythos 5.2 (`anthropic.claude-mythos-5-2`) is listed with `global`, `us` and `eu`. Claude Mythos 5.1 (`anthropic.claude-mythos-5-1`) is listed with `global` and `us` only. Neither shows `jp` or `au`. Without verification, the hobbyist has to pick a model outside the Mythos family, such as `global.anthropic.claude-sonnet-5-5`.